Security considerations apply while debugging Model Context Protocol (MCP) integrations, and they fall into two groups. Sensitive data is the first: sanitize logs, protect credentials, and mask personal information. Access control is the second: verify permissions, check authentication, and monitor access patterns. MCP's Security Best Practices guide gives a full treatment of attack vectors and mitigations.